For a week, Aisha, a clinic receptionist, got a short summary from Claude in Slack every morning and a wrap each evening. Then a different message arrived: "Your daily briefs are paused. Connect your Claude account to keep them going."

Nothing is broken. Aisha accepted Claude Tag's daily brief offer without having connected a Claude account, so the scheduled messages were billed to her organization inside the limits for one-to-one DMs from such members. Those limits are 7 days from her first organization-billed DM, $50 of usage (or the organization's **Default spend limit** when lower), and 50 sessions. Reaching any one of them pauses the briefs and produces that message.

To keep them going, she connects her Claude account. From then on her DMs with Claude run on her own account and bill to her own seat.